An investigator who is unsure whether the study intervention caused an adverse event should rate it "Possible" or "Probable," and either rating is reported as related, as is Definite. Events rated Unlikely or Not Related are reported as unrelated. Every event gets this assessment, with the reasoning documented. The five ratings make up the 5-point attribution scale that the clinical-trial-protocol skill in Anthropic's life-sciences repository prescribes for subsection 8.3.3.2, Relationship to Study Intervention.